# Worked example: a refactor in Claude Code, from wrong turn to pull request

Priya asks Claude Code to refactor a billing module. Her prompt starts a turn, so Claude Code creates a checkpoint, a restore point, and snapshots the files Claude edits.

**The wrong turn.** Claude changes `invoice.py` and `tax.py` with its file editing tools. It then runs a formatter through Bash, which modifies those two files and also `report.py`. Priya dislikes the approach and stops for the day.

**The rewind.** Next morning she resumes the session. Checkpoints are saved with the conversation, so they are still available. She presses `Esc` twice (running `/rewind` does the same) and can restore code, conversation, or both, or summarize part of the conversation from a selected message. She restores both.

`invoice.py` and `tax.py` return to their earlier state. `report.py` keeps the formatter's changes, because a Bash command made them and Claude had never used its file editing tools on that file in the conversation. Priya reverts it herself.

**Checking space.** The second attempt runs long, so she types `/context` to see what is using the context window. That window is the session's working memory: conversation history, file contents, command outputs, CLAUDE.md, auto memory, loaded skills, and system instructions. It fills as she works, until compaction summarizes it.

**The pull request.** Priya opens a pull request on GitHub. Her team uses Claude Ship, a set of three agents that help get a team's GitHub pull requests ready to merge: Code Review, PR Steward, and Claude Approvals.